Halfway through a release branch, a backend developer named Ife has uncommitted work in her repository and wonders whether a security review of her service's settings will alter her files.

The Configuration Interaction Audit, stage 3 of the attack-surface-analysis skill in the Claude Security plugin for Claude Code, never edits the user's checkout. Claude is told to deliver each fix as a patch file under the stage's `fixes/` directory and to report it as unverified. Ife can read those patches and judge them herself. If Claude writes a fix for a finding that is not confirmed, meaning a clean validating agent did not confirm it, that patch takes the prefix given in the skill's `SKILL.md` and is counted nowhere in the results.